Which Claude model introduced the checking of sent-back thinking? When an application returns earlier thinking blocks in a Claude API request, models with preserved thinking test those blocks against the conversation that produced them, a step known as the prefix check. The first model to do so is Claude Fable 5.1, which you select with `model="claude-fable-5-1"`.